**Getting complete token and cost totals**

Accounting for all the tokens and cost of a Claude Agent SDK run means looking beyond the main agent loop. The result's `usage` field stops at that loop, so it is the wrong basis for a whole-tree figure. The field meant for whole-tree accounting is `modelUsage`, or `model_usage` in Python, where the value may be `None` and should be checked.